**The `knowledge-work-plugins` repository**

`knowledge-work-plugins` is Anthropic's GitHub repository, at github.com/anthropics/knowledge-work-plugins, that holds the role plugins listed in Anthropic's directory. Every plugin in it is a working instance of the Claude plugin folder layout. Its `productivity` plugin is a compact one to read first: a short manifest, an `.mcp.json`, four skills, and no build step. Authors should copy an example's structure and leave its contents behind.